Halfway through hunting for funding programs, a grant-finder for small nonprofits gets an incomplete response from the Claude API. Its developer plans to tidy the partial text and add a user message asking for the rest.

Both ideas should be dropped. When server-side tools such as web search hit the iteration limit of the API's server-side sampling loop, the response carries `stop_reason: "pause_turn"`. Resuming takes two steps: append the content unmodified as an assistant message, then send the request again. In Python:

```python
messages.append({"role": "assistant", "content": response.content})
response = client.messages.create(
    model="claude-opus-5-6", max_tokens=16000, messages=messages, tools=tools
)
```

Do not add a user message like "Continue." The API detects the trailing `server_tool_use` block and resumes automatically. Limit how many times this repeats, and once a response has a `container`, pass the last `container.id` as `container` too.